**Q: In the claude-for-legal product-legal profile, my understanding is that "Launch review process" is the logistics and "Review framework" is the substance. Is that right?**

Yes, that is a fair reading of how `/product-legal:customize`, the profile-editing skill in Anthropic's Product Counsel plugin, lists them. Launch review process covers intake (Jira, Linear, Asana or a doc), the review SLA, launch tiering and where PRDs are located. Review framework covers the categories that you review launches against, listed as privacy, IP, safety, claims, regulatory, accessibility, security, etc., along with the depth you go into on each one. A change of intake tool belongs to the first area, while going deeper on accessibility belongs to the second.